`st.chat_input` collects each new customer message in the Python Streamlit app of Anthropic's Claude customer support example. The text is echoed as a user message, then passed to `process_user_input` on `chatbot`, an instance of the `ChatBot` class that wraps the Anthropic SDK. A spinner shows during the call, and the reply fills an empty placeholder.

```python
if user_msg := st.chat_input("Type your message here..."):
    st.chat_message("user").markdown(user_msg)

    with st.chat_message("assistant"):
        with st.spinner("Eva is thinking..."):
            response_placeholder = st.empty()
            full_response = chatbot.process_user_input(user_msg)
            response_placeholder.markdown(full_response)
```